Research nurses at a trial site will have to thaw a frozen product and dilute it before each dose, and the medical writer is unsure whether those steps belong in the protocol or somewhere else.

In the NIH-FDA clinical trial protocol template for Phase 2 and 3 IND/IDE studies, an asset of the clinical-trial-protocol skill in Anthropic's anthropics/healthcare repository, Section 6.2.4, "Preparation," handles this. It covers preparation of the study intervention and the control product, including anything that study staff and/or participants must do. Thawing, diluting, mixing and reconstitution instructions go in 6.2.4, as appropriate, or within a MOP (manual of procedures) or SOP (standard operating procedure), so the writer has a choice of location. Had the trial tested a device, the same subsection would hold any relevant assembly or use instructions.